Two tickets sit on the board of a library-cataloguing assistant: "register the county library with Anthropic" and "declare that it qualifies." The company provides Claude through Amazon Bedrock and has already found the library on Anthropic's eligibility list.

One call closes both tickets. For Enterprise Frontier Safeguards (EFS), creating the user profile, which identifies an end customer to Anthropic, also attests that the customer is on the list. The Python SDK's beta method takes a name, the attestation and a beta flag:

```python
import anthropic

client = anthropic.Anthropic()

profile = client.beta.user_profiles.create(
    name="Example Co",
    policy_attestations={
        "efs_edc_20261119": {
            "type": "list",
            "eligibility_list_id": "elst_011CZkZEw1jJdr7oATSiWoB2",
        },
    },
    betas=["platform-efs-attestation-2026-11-05"],
)

print(profile.id)
```

`eligibility_list_id` is the `elst_` ID of the newest list, fetched during the eligibility check. The printed ID begins with `uprof_` and gets stored as `PROFILE_ID`. Onboarding then pauses until Anthropic approves the profile.